To review one flagged provider, an investigator using Anthropic's Claude for Healthcare fraud-detection skill gets the evidence gathered in one place. That means the claim lines involved, the dollar exposure, a narrative of the scheme, the reasoning of the model-based adjudicator, and the precise NCCI/PFS/LEIE/LCD row behind every finding. Policy text is quoted word for word from MLN1783722, the NCCI Policy Manual, or the LCD or state-manual paragraph that governs. This bundle is the referral packet, saved as `packet-<npi>.html` with a companion `.xlsx`.